**Audit logs under the unified HIPAA configuration**

Audit logs record administrative changes in a Claude Enterprise organization, and applying the unified HIPAA configuration is one example of such a change. They don't include session content. To read chat activity, local Claude Code and Cowork sessions, or cloud sessions, the organization uses the Compliance API instead, which must be on for the organization.